Macrobond Assist appears in the Claude marketplace under the tagline "Spend your time on the analysis, not on finding the data". The plugin connects Claude to licensed macroeconomic time series, and its listing makes three short claims about it: "Private by design.", "Grounded in trusted macro intelligence." and "Ready for institutional AI deployments." These descriptions are the listing's own wording.